A credential with a role below Developer, or one from an organization other than the one carrying the customers' traffic, doesn't meet the requirement for onboarding calls in Enterprise Frontier Safeguards (EFS). Besides a suitable credential, the platform needs the matching script with its instructions, which come from its Anthropic account team, and the newest version of Anthropic's eligibility list. Its organization must also be set up to offer EFS. Together these make up the four prerequisites of the standard EFS onboarding flow.